An agency that writes marketing copy wants a separate long-lived notebook for each client brand, plus an admin screen showing which notebooks were set up last quarter, retired ones included. The developer was about to track all of this in a spreadsheet.

Memory stores in Claude Managed Agents (beta) cover both needs. A memory store is workspace-scoped persistent memory that survives across sessions. `POST /v1/memory_stores` (CreateMemoryStore) creates one and takes `name`, `description` and `metadata`:

```json
{"name": "Acme Coffee", "description": "Brand voice notes"}
```

For the admin screen, `GET /v1/memory_stores` (ListMemoryStores) lists stores. It accepts `created_at_gte` and `created_at_lte`, which bound the creation time to the quarter, and `include_archived`, which brings in the retired brands' archived stores. Both endpoints use the beta header `anthropic-beta: agent-memory-2026-07-22`.